Income arrives unevenly for Noor, a freelance illustrator. She wants to see where her personal spending goes, whether this month is worse than the last, and what the coming weeks might cost her.

The Era Context plugin, listed in the Claude marketplace for managing personal finances using Claude, has a group of five tools whose names begin with the prefix insights:

```
insights__analyze_spending
insights__compare_spending_periods
insights__forecast_spending
insights__get_cash_flow
insights__get_daily_financial_summary
```

Three of the names concern spending directly: analyzing it, comparing it across periods and forecasting it. Those match Noor's three questions in order. The remaining two name cash flow and a daily financial summary, which are relevant to someone whose earnings vary. Era Context's listing also says that users can "fix overspending," and that phrase is the listing's own claim.